Workflow run threads in Claude Managed Agents (beta) with async tools inherit the rules for a subagent's thread and add two. First, any stop other than the budget fails the thread, ends its scripts and closes its open calls, including calls that wait on you. Second, the server ends the thread's scripts and closes their calls when it accepts the thread's result. If you send a result for such a call after the server has archived the thread, the request can return 400.